**Refusing oversized files**

A bioinformatics researcher, Noor, works in folders full of huge data exports. She wants her Claude Code plugin to turn down operations on very large files, and the rule is a simple numeric comparison.

The hook migration guide in the plugin-dev toolkit treats this as a job for a command hook, a hook that runs a script, because the validation is purely mathematical or deterministic. Its example:

```bash
#!/bin/bash
# Check file size quickly
file_path=$(echo "$input" | jq -r '.tool_input.file_path')
size=$(stat -f%z "$file_path" 2>/dev/null || stat -c%s "$file_path" 2>/dev/null)

if [ "$size" -gt 10000000 ]; then
  echo '{"decision": "deny", "reason": "File too large"}' >&2
  exit 2
fi
```

The script tries `stat -f%z` and falls back to `stat -c%s`. When the size exceeds 10000000, it prints a denial with the reason "File too large" to stderr and runs `exit 2`. The guide's other scripts fill `$input` with `input=$(cat)`.